**I call Claude on Bedrock with Boto3. Does the new `2026-10-21` default affect me?**

*I heard that Claude models 4.6 and lower can throw 400s on Amazon Bedrock because of a new API version. We use `InvokeModel` from Boto3 in Python. Do we need to switch or pin something?*

That default doesn't touch your requests. It belongs to the latest Anthropic SDK, which sends API version `2026-10-21` by default. When you call `InvokeModel` through an AWS SDK such as Boto3, you set `anthropic_version` in the request body yourself, so the value is the one you wrote. Both routes are supported for Claude on Bedrock's `bedrock-runtime` endpoint: Anthropic's client SDKs, or an AWS SDK used directly. Boto3 is installed with:

```bash
pip install "boto3>=1.28.59"
```